**Walkthrough: which built-in tool serves each step of a log investigation**

Suppose an agent in Claude Managed Agents (beta) is asked to find out why a nightly build fails and to fix the cause. The developer has listed the built-in toolset, `agent_toolset_20260401`, in the agent's `tools`. That list sets what is available, and within the session Claude can use those tools autonomously. The steps below map the job onto the tools.

1. Locating the logs suits `glob`, which matches file names quickly against glob patterns.
2. Finding the error lines suits `grep`, which searches text with regex patterns.
3. Opening a suspect file takes `read`, which reads a file from the sandbox filesystem.
4. Rerunning the build takes `bash`, which executes bash commands in a shell session.
5. Researching an unfamiliar error can use `web_search` to search the web and `web_fetch` to pull content from a URL. Amazon Bedrock does not offer these two tools.
6. Changing one line calls for `edit`, which replaces a string in a file, while a new report file calls for `write`.

Step 4 may print a great deal of text. Once a tool's output passes 100,000 characters, roughly 25,000 tokens, Claude Managed Agents saves it to a file in the sandbox automatically. The model is given a shortened preview along with the path, and the complete output remains readable at that path.

The calling pattern changes in a session with async tools. There the agent invokes its tools from scripts, and more than one script can use the shell.